Players in an escape room type questions to a hint-giver built on the Claude API, and each hint should reflect the minutes left on the clock. The value changes with every message, while the room's long puzzle script should keep being read cheaply from Claude's prompt cache.

Two habits make that work. First, append the clock line to the end of the newest user turn, after the last cache breakpoint (the marker that ends the cached prefix). Second, resend every earlier turn exactly as it went out, stale line included:

```text
Earlier user turn: Is the globe a clue? [41 minutes left]
Newest user turn:  We opened the chest. [33 minutes left]
```

The "41 minutes" line is outdated and stays anyway. The cache matches the prefix byte for byte, so deleting or updating that line would invalidate everything after it.